# Side by side: "on by default" versus "always on" thinking in Go

Two phrases describe how recent Claude models handle thinking, the reasoning that precedes an answer, and they mean different things for code written with the Anthropic Go SDK. Claude Opus 5 has thinking *on by default*. Claude Opus 5.5, Claude Opus 5.6 and Claude Sonnet 5.6 have it *always on*.

| | Claude Opus 5 | Claude Opus 5.5, Opus 5.6, Sonnet 5.6 |
|---|---|---|
| `Thinking` left unset | adaptive thinking runs | the model thinks |
| Adaptive union sent | same as unset | same as unset |
| Default effort | `high` | `medium` |
| `OfDisabled` at effort `high` or lower | accepted | 400 |
| `OfDisabled` at `xhigh` or `max` | 400 | 400 |
| `ThinkingConfigParamOfEnabled` (token budget) | 400 | 400 |

**What the two groups share.** Neither needs a `Thinking` field in `anthropic.MessageNewParams` in order to reason, and neither takes a token budget.

**Where they part on disabling.** A default can be overridden, so Claude Opus 5 accepts this value, provided effort stays at `high` or below:

```go
Thinking: anthropic.ThinkingConfigParamUnion{OfDisabled: &anthropic.ThinkingConfigDisabledParam{}},
```

The same line fails on the three always-on models, and no effort level rescues it.

**Where they part on effort.** Effort is the setting that controls how deep the thinking goes, set in Go through `Effort` under `OutputConfig`. A request that omits it runs at `high` on Claude Opus 5 and at `medium` on Claude Opus 5.5, Claude Opus 5.6 and Claude Sonnet 5.6.

**What replaces the off switch.** For shallower reasoning from Claude Opus 5.6, Claude Sonnet 5.6 or Claude Opus 5.5, reduce `Effort` from its `medium` default and leave `OfDisabled` out of the request.